What-if scenario analysis, as Anthropic's guide "The AI Investment Firm" describes it, has Claude flex the drivers in the analyst's Excel model and list exactly which cells changed. The example scenarios are "gross margin down 200 basis points and the buyback halves" and "exit at 9x in year four." With the changed cells listed, the team can check the math cell by cell and focus its discussion on whether the assumptions hold.